To let an agent in Claude Managed Agents write programs that coordinate many agents and start runs of them, a developer needs one beta header. The feature, dynamic workflows, is in beta on the Claude API, Claude Platform on AWS, and Claude Models on Google Cloud (Anthropic managed). Its single required header carries the product name followed by the date 2026-04-01:

```
managed-agents-2026-04-01
```